`Sonnet 4.6` is the label a developer sees in Claude Code's `/model` picker, the interactive model list, for a gateway-discovered model sent with nothing but the ID `my-gateway-claude-sonnet-4-6`. Claude Code recognizes that ID and shows the model's name. An ID it doesn't recognize is displayed as written. A gateway operator who wants a different label can send one in the `/v1/models` response, provided it isn't identical to the `id`, using the `display_name` field.